**Our platform team says the new MCP gateway "definitely rejects bad tokens." Can self-hosted Claude Managed Agents prove that, so I don't have to forge JWTs by hand?**

The server binary has a command for it. `./cma-server check-gateway` sends an MCP gateway both valid and invalid agent identity tokens, the short-lived JWTs that a self-hosted Managed Agents server signs to name an agent. For each request it sends, it prints one line with the gateway's answer.

The result is at the end. A passing run prints a line that starts with `check-gateway: PASS` and exits with code `0`. A failing run exits with code `1` and explains the problem on a line that starts with `check-gateway:`. Both outcomes share that prefix, so look for `PASS` or read the exit code.

```bash
./cma-server check-gateway -config check-gateway.yaml -agent agent_011CYm1BLqPXpQRk5khsSXrs \
  -url https://mcp-gateway.example.com/tickets
```